The Founder's Playbook, Anthropic's guide to building an AI-native startup, recommends a two-step way to prepare customer interview questions: the founder drafts them by hand first and then asks Claude to audit them. The audit request is specific. Claude is asked to flag any question that is leading, future-facing, too broad, or likely to produce a socially desirable answer rather than an honest one. The founder then asks Claude to suggest a follow-up probe for the two or three moments in the interview most likely to generate deflection.